A support engineer set 30-day cleanup periods in Claude Desktop's third-party mode, then spot-checked a shared computer and found chats and tasks far older than that. She suspects the setting failed to apply.

It may be working as designed. `chatSessionRetentionDays` and `taskSessionRetentionDays` (both since version 1.52386.0) delete chats and tasks after a number of days without activity, but they do not remove everything idle. They keep, for example:

- sessions running or on screen in the active window
- sessions under another computer login or organization ID
- unlisted background tasks
- a task's artifacts
- chats and tasks of a project used in the period or with a scheduled task on
- that scheduled task's runs too, but only while the project coordinator is on and can run

She compares the surviving items with this list, which is not exhaustive. She also checks the values themselves, since an unreadable value deletes nothing.